**Where do `RequestInit` settings go when the SDK makes the fetch call for me?**

*I'm new to the Anthropic TypeScript SDK. With plain `fetch` I'd pass an options object myself, but here I never see the call.*

Put them in `fetchOptions`. That object holds `RequestInit` options, the settings that `fetch` accepts, and the SDK uses them while keeping the existing `fetch` function. You don't have to write a replacement `fetch` for this.

```typescript
const client = new Anthropic({
  fetchOptions: {
    // `RequestInit` options
  }
});
```

There are two places to supply it: when you create the client, as above, or when you make an individual request. If both places set options, the request-specific ones override the client's. Swapping in a different `fetch` implementation is a separate job, done with `new Anthropic({ fetch })` or by assigning `globalThis.fetch`.